**How to add prompt support to a Python MCP client**

A Model Context Protocol (MCP) client needs two methods to work with a server's prompts: one that lists all the prompts available on the server, and one that retrieves a specific prompt with variables interpolated into it. Both methods below belong to a Python client class whose `self.session()` gives access to the session with the MCP server.

**Step 1: list the prompts.** Call the session's `list_prompts()` method, await it, and return the `prompts` field of the result.

```python
async def list_prompts(self) -> list[types.Prompt]:
    result = await self.session().list_prompts()
    return result.prompts
```

The caller receives a list of `types.Prompt` objects.

**Step 2: retrieve one prompt.** Accept the prompt's name and a `dict[str, str]` of arguments, hand both to the session's `get_prompt` method, and return the `messages` field of the result.

```python
async def get_prompt(self, prompt_name, args: dict[str, str]):
    result = await self.session().get_prompt(prompt_name, args)
    return result.messages
```

This second method is the one that handles argument interpolation. The values in `args` are injected into the server's prompt function, so the text that comes back is already filled in.

**Step 3: send the messages to Claude.** What `get_prompt` returns is a conversation that is ready to be fed directly into Claude.

The two methods read different fields of their results. Listing uses `result.prompts` and takes no arguments, while retrieval uses `result.messages` and needs both a name and an argument dictionary.